**Protecting local work and existing commits from the agent**

Local work that a user never asked to throw away is protected in Claude Code as of version 2.1.183: without such a request, `git reset --hard`, `git checkout -- .`, `git clean -fd` and `git stash drop` are all blocked. Commits that the agent didn't create during the current session are covered too, because `git commit --amend` is blocked for them. Both protections arrived as a safety improvement to Claude Code's auto mode.